An `org:admin` token is one of the two admin credentials that the Claude API accepts for adding an OpenTelemetry destination through the Admin API. A destination tells the API which OTLP endpoint receives its spans and how to authenticate there. The token must be for a service account that holds the admin role. The other accepted route is signing in to the `ant` CLI as an admin. A Console Admin API key never works for changes to destinations, and other API keys are refused by default as well.